**Parallel sessions or the same conversation for suggested work**

Suppose Claude proposes three fixes at once in a local, SSH, or cloud session of Claude Code in the Claude Desktop app. On the Code tab's current layout, one click can put every fix in a session of its own so that all three proceed side by side, and that click is on **Start all**. If you would rather have Claude receive the proposed work as a message in the conversation that is already open, the button to use is **Do it here**.